A novel-drafting tool on `claude-fable-5-1` saves each manuscript chat so that writers can resume it weeks later. After a Claude API 400 error that a thinking block "is bound to a different conversation," its developer sent `"drop_block"` once and saw the request succeed. The next turn failed again.

The value belongs to `thinking.block_binding.prefix_mismatch_behavior`, a preserved thinking control that makes the API drop thinking invalidated by a change to earlier content. The Claude API doesn't store it between requests. Every later request in that conversation must send it, along with the beta header `anthropic-beta: thinking-binding-controls-2026-08-01`.

Fixing the code doesn't repair chats already on disk, because a saved conversation still holds the change. The developer should store the setting with each affected manuscript chat and send it on resume. It can be left off once the invalid blocks are out of that history.